# Comparing neighboring scripts in the `ant` CLI repository

Several scripts in anthropics/anthropic-cli, the repository of the `ant` Claude Platform CLI, come in pairs that are easy to confuse. The table sets each pair side by side.

| Pair | First script | Second script |
|---|---|---|
| Run or build | `scripts/run` builds the CLI from source and runs it | `./scripts/build` produces a standalone `ant` binary in the repository root |
| Test or mock | `./scripts/test` runs the tests and most of the time manages the mock server | `./scripts/mock` lets you run the mock server yourself |
| Link or unlink | `./scripts/link` with no arguments defaults to `../anthropic-go` | `./scripts/unlink` undoes the link |

The first pair differs in its result. A call such as `./scripts/run messages create --help` compiles and executes in one step, while the build script is the alternative for someone who wants a standalone binary.

The second pair differs in who handles the mock server, which is the server, set up from the OpenAPI spec, that the tests run against. The test script usually manages it. Starting it with `./scripts/mock` is useful when, for example, a contributor wants to run `ant` against it manually.

The third pair concerns the Anthropic Go SDK, on which the CLI is built. Linking connects the CLI to a different version of the SDK, and `../anthropic-go` is the location used when no argument names one. Unlinking reverses that step.